An IT administrator rolls out Claude Code plugins from a remote marketplace to the whole company. She wants those plugins treated as the company's own, and her managed settings still carry a `pluginDigests` entry from an earlier setup.

As of Claude Code 2.1.325, plugins of a remote marketplace count as the organization's when managed settings declare them, enable them, and list them in `prependPlugins` or `appendPlugins`. All three conditions come from managed settings. The release also deprecated `pluginDigests`, and Claude Code now ignores it, so her existing entry has no effect. Her check is that each company plugin is declared, enabled and present in one of the two lists.